# Impact assessment: what to inventory before EFS ZDR takes effect on the Claude API

Enterprise Frontier Safeguards zero data retention (EFS ZDR) is a beta data handling arrangement for the Claude API. It applies once your setup takes effect, and its feature ratings cover `api.anthropic.com` only. Under it, "not stored" means not stored by Anthropic, because Sealed Safety Data goes to your own storage. An inventory of Messages API platform features should sort them into three groups.

**Features that may stop working**

- Structured outputs are turned off with Claude Fable and Claude Mythos models if the organization uses a customer-managed key.
- The Batch API (`/v1/messages/batches`) refuses new batches for some organizations under EFS ZDR. The same refusal can occur with Anthropic Human Review off.

**Features outside the arrangement**

Agent Skills, batch processing, the Files API, the MCP connector, MCP tunnels, programmatic tool calling, and dynamic filtering for web search and web fetch are all rated "No." They are equally ineligible for Legacy ZDR and HIPAA readiness. Do not count on the API to block them. Data they handle follows each feature's own retention policy, and for batch processing that policy is 29 days, since async storage is required.

**Features covered with a qualification**

| Feature | Artifact kept | HIPAA eligible |
| :-- | :-- | :-- |
| Structured outputs | JSON schema, up to 24 hours since last use | Yes, with no protected health information in the schema |
| Cache diagnostics (`diagnostics`) | Fingerprint of cryptographic hashes and token-count estimates, held briefly for comparison with the next request | No |

Both are rated "Yes (qualified)" for ZDR, and neither stores your prompts or Claude's outputs.